Running one less helper process costs a library dependency when a SPIFFE workload authenticates to the Claude API through an Anthropic SDK. The application needs a SPIFFE Workload API client in its own language, for example go-spiffe in Go or py-spiffe in Python, both mature, to pull the JWT-SVID identity token directly. This approach is called a token provider, and Java's SDK does not take one. Where minimal code or coverage of all SDK languages matters more, have spiffe-helper maintain the JWT-SVID in a file for the SDK to read.